A latency target in a measured latency search comes with a written meaning for success. The search compares many latency changes to a Claude API workload on an eval, in passes, each of which runs a set of configurations over the same tasks. Where a target exists, the first decision rule states what "meets the target" means before the first comparison. One example definition: the point estimate is under the target in every pass.